**`error.details.error_code` on the RBAC group default settings endpoint**

`error.details.error_code` is the response-body field in which `POST /v1/organizations/claude_code/managed_settings/rbac_group_default` reports its specific error codes, such as `settings_document_limit_exceeded` (HTTP 400) or `sandbox_egress_restricted` (HTTP 403). The endpoint can also return the general HTTP errors of the Claude API. It updates the default Claude Code managed settings and belongs to the Claude Code Managed Settings API, a beta for Claude Enterprise organizations only.